**`user.custom_tool_result`: early replies and duplicates**

`user.custom_tool_result` can go out right after the `agent.custom_tool_use` event for an allowed call arrives; Claude Managed Agents (beta) doesn't require you to wait for `session.status_idle`. In a session without async tools, an idle event with a `requires_action` stop reason is still emitted for that call, and your client may disregard it. If a second result is sent for the same call, the server accepts it, but it changes nothing.